**Q: I came over from devices, where an NSR determination is part of IDE planning. As I understand it, the clinical-trial-protocol skill says drugs have nothing equivalent. Have I got that right?**

You have. The notes in the research step of Anthropic's clinical-trial-protocol skill (healthcare plugin, anthropics/healthcare repository) state that an IND (Investigational New Drug application) is required for all drugs and biologics, with no NSR (nonsignificant risk) exemption. The same notes make three more points. For drugs and biologics, "Pathway determines everything". NCE (new chemical entity) status affects exclusivity and data requirements. ICH guidelines are mandatory for protocol design. The skill's README warns that its output is not medical, legal or regulatory advice.